A local Claude Cowork session depends on the Claude Desktop app, which has to stay open for the entire task. If the app is closed or the computer goes to sleep partway through, the session may end and Claude stops working on the task. Cowork is the feature in which Claude works through multiple steps toward a described outcome, and this requirement applies to local sessions in the legacy setup, where **Chat** and **Cowork** are separate options. Sessions in the cloud behave differently and continue in the background.